Threat-model artifacts, AI-pentest artifacts and executions, SBOM (software bill of materials) and supply-chain components, and scan histories held in the Conviso Platform can all be read from an MCP client, an application that speaks the Model Context Protocol. So can the platform's companies, projects, issues, assets, tickets, requirements and applications. The read tools for all of these record types come from the Conviso MCP Server, a plugin listed in the Claude marketplace.